In the risk column of a credential inventory, a developer at a concert-venue booking platform typed "edits Slack settings, low" beside the key that changes Claude's add-ons. That entry understates what the key can do.

The key is an Enterprise Admin API key with the `write:claude_tag` scope, used with the Claude Tag API, a beta for Claude Enterprise organizations only. Its risk is code execution. The scope is enough by itself to add a plugin to a Claude Tag Bundle, which gives Claude tools in the Slack channels and workspaces that it's attached to. Once a plugin is added, its hooks and MCP servers run in the sessions that use the Bundle.

A more accurate entry reads "can add code to Claude's Slack sessions." The recommended safeguard is to limit who holds a key with `write:claude_tag`, so the inventory should also name a short list of holders.